**Q: Which reset windows can an Anthropic spend limit use in Terraform?**

Three values are available for the optional `period` argument of the `anthropic_beta_spend_limit` resource: "daily", "monthly" and "weekly". The period is the length of the window the limit resets over, and `amount` caps spend within each such window. With `amount = "50000"` and `period = "weekly"`, for example, a USD organization caps that scope at $500.00 in each week. Not every organization can use every period, so a listed value may still be refused for yours. Configuring a different `period` later destroys and re-creates the resource rather than updating it.